A retired geography teacher named Walter plans his walking trips with Claude on his iPhone. His daughter tells him over the phone that he should get the newest version of the app, and he asks her to spell out exactly what to press, one step at a time.

The manual update of Claude for iOS takes four steps, all in the App Store:

1. Open the App Store.
2. Tap the "My Account" button or your photo at the top of the screen.
3. Scroll down to see pending updates.
4. Tap "Update" next to Claude for iOS.

The last tap brings Walter's app to the newest version. For people on Enterprise plans who use Claude for Intune, the managed version of Claude for iOS, the IT team controls update timing if the organization installed it through Intune.